Timing matters for a tool-using agent that triggers summaries automatically, for example whenever its history grows past a size it has chosen. If the trigger fires in the middle of a tool loop, the last assistant turn may still be waiting on a tool result, and the Claude API refuses to summarize a history in that state. The agent should deliver the outstanding results before asking for the summary. This restriction belongs to on-demand compaction, the `compact-2026-09-04` beta.